**Which environment variable takes a service account key file?**

*I have a service account key file for Claude Models on Google Cloud (Anthropic managed). There are `ANTHROPIC_GOOGLE_CLOUD_*` variables for project and workspace, so which one is for the credential?*

None of them is. The SDK client has no environment variable of its own for the credential. It gets its token from Google's Application Default Credentials (ADC), so set ADC's variable, `GOOGLE_APPLICATION_CREDENTIALS`, to the path of the key file:

```bash
export GOOGLE_APPLICATION_CREDENTIALS=/path/to/key.json
```

A key file is only one of the sources that ADC supports. Workload Identity Federation and service account impersonation also work with Claude Models on Google Cloud (Anthropic managed), and you configure them as you would for any Google Cloud API.